Backend access and capacity is the first component of the production-ready stack in Anthropic's article "Don't let infrastructure slow down your agent build." The article says that without API access to a system, an agent has no tool to call in production. Exposing that access is the system owner's work and can take months, depending on the organization. Capacity is, in Anthropic's experience, frequently overlooked: most internal systems are built for humans, and their rate limits usually tolerate a person clicking but aren't set to support multiple concurrent agent tool calls.